**`IClosedCaptionController::SetTranslationLanguage(int)`**

`SetTranslationLanguage(int)` chooses the language into which live transcription is translated in the Zoom Meeting SDK for Windows. The method sits on `IClosedCaptionController`, the caption interface, and takes an integer language ID. Passing 1 selects Chinese, while passing -1 disables translation. The Zoom plugin's Windows example in anthropics/knowledge-work-plugins passes 1 and reports an error if the result is not `SDKERR_SUCCESS`.

```cpp
// Set translation language (1 = Chinese, -1 = disable translation)
err = g_captionController->SetTranslationLanguage(1);
if (err != SDKERR_SUCCESS) {
    std::cerr << "Failed to set translation language: " << err << std::endl;
}
```